Nobody has touched a veterinary clinic's appointment assistant since it launched on Claude Opus 4.5. A contractor hired to bring it to Claude Fable 5.2 wants to know the full scope before quoting a price.

The migration comes in layers. Code on Claude Opus 4.8 works through the Claude Opus 5 migration checklist, with `claude-opus-4-8` as the model ID being replaced, plus the items specific to Claude Opus 4.8, which win where the two differ. Older Opus models do all of that and add extra steps, grouped as "4.7 or earlier", "4.6 or earlier", "4.5 or earlier" and "4.1 or earlier".

Every group that includes the current model applies. For the clinic's Claude Opus 4.5 code, that is three groups: 4.7, 4.6 and 4.5 or earlier. The 4.1 group doesn't apply, since Claude Opus 4.5 is newer than that.